**Custom-role connector permissions in Claude Mobile**

Claude Mobile on iOS and Android enforces the connector permissions set on Claude Enterprise custom roles, which apply to members whose role is set to "Custom." Blocked tools are stripped from Claude's view, and calls to them are rejected. One display exception exists: until interface updates ship, a blocked tool may still look active in mobile connector settings. It can't be used despite that appearance.